Two separate services handle bulk Claude work at a camping-gear rental company. One submits product Q&A requests, and another, maintained by a different team, collects the answers later. The second team asks which API version its parser should expect, assuming that its own download call decides.

The submitting side decides. In the Message Batches API, which processes many Messages requests asynchronously as one Message Batch, results use the API version of the request that created the batch. The version is therefore settled by the create call.

For the two teams, the practical step is to record the API version next to the batch `id` when the batch is created. The collecting service can then look it up and parse each results file according to the version that the submitting service used.